**Headers an MCP client sends with a POST**

A Model Context Protocol (MCP) server on Streamable HTTP (revision 2026-07-28) may answer a request with plain JSON or with a Server-Sent Events stream, so the client has to declare support for both. Each POST MUST also carry the request metadata headers, with the caveat that header requirements for notification POSTs are left undefined in this revision. The declaration of the two content types, `application/json` and `text/event-stream`, is required and goes in the `Accept` header.